**Q: My plugin's name is definitely unique, but the upload to our library still came back 409 with `skill_name_taken`. I don't see that skill anywhere in the Plugins API. What's colliding?**

The clash is with one of the skills inside your Plugin, not with the Plugin's name. When a Plugin is headed for the organization's library marketplace, Create Plugin (`POST /v1/organizations/plugins`, in the Claude Plugins API for Claude Enterprise organizations) refuses it if one of its skills shares a name with an organization skill that this API does not list. The response is HTTP 409 with `error_code` `skill_name_taken`, and `details.skill_name` gives the conflicting name. You have two fixes: rename the skill in your Plugin, or remove the organization skill in claude.ai.